**I've run Ubuntu for years and I'm setting up Bash sandboxing in Claude Code. Is there an AppArmor profile available for it, or would I have to write my own?**

One is available. The Claude Code docs include an AppArmor profile for Ubuntu, and it is on the "Troubleshoot Bash sandboxing" page. That is the same page where you look up a command's error message when it fails after sandboxing is on.

Bash sandboxing is the feature that runs Claude's shell commands under limits set by the operating system. Because Ubuntu is Linux, install the two required packages first, then run `/sandbox` in Claude Code and choose a sandbox mode. The "Set up Bash sandboxing" guide walks through those two steps.